**Why precision pays off when prompting Claude**

A capable person on their first day at a company can write, reason and build, yet that person does not know how the team names things, which report layout the manager expects, or how polished a first draft should be. Anthropic suggests picturing Claude in this position, as a brilliant new employee who has not yet learned your norms and workflows. For current Claude models, a group that includes Claude 4.6 and later models and Claude Haiku 4.5, the result gets better the more exactly you explain what you want.

Two habits follow from this picture. The first is to give clear, direct, explicit instructions, including the output format and any constraints. Claude responds well to such instructions, and being specific about the desired output can help improve it.

The second habit concerns ambition. When you want work beyond what the task strictly requires, you ask for it outright instead of hoping Claude will infer it from a vague request. Compare these two prompts:

```text
Create an analytics dashboard
```

```text
Create an analytics dashboard. Include as many relevant features and interactions as possible. Go beyond the basics to create a fully-featured implementation.
```

The longer version is the more effective one, because it states the extra scope in words.

The employee comparison also supplies a test. Give the prompt to a coworker who knows little about the task and ask them to carry it out. A prompt that would leave that coworker confused will leave Claude confused as well, and it needs more detail before it is sent.